**Q: Before a client meeting I only want the headline on alternatives, and sometimes one holding. Does Claude for Financial Advisors have shorter CAISey questions than the full brief?**

A: It has two, both in `ask-caisey.md` in Anthropic's plugin. The held-away check before a meeting asks CAISey, CAIS's assistant, how many alternative investment positions the household holds, the total estimated value with the as-of date of each figure, and whether any capital calls are upcoming, with amount and due date. The single-position question names one fund and asks for the account, share class, commitment, called to date, unfunded commitment and NAV, each with its as-of date. Both end by asking CAISey to name the household and to list households if more than one matches.